**Annotated reading: launching the shell behind Claude's bash tool**

With the bash tool (`bash_20250124`), Claude decides which command to run and nothing more. Whoever writes the application is responsible for the shell process, the timeout and the safety checks, and several of those duties show up in the Python code that starts the shell:

```python
import subprocess

keys = ["ANTHROPIC_API_KEY", "ANTHROPIC_AUTH_TOKEN", "ANTHROPIC_IDENTITY_TOKEN"]
unset = [arg for key in keys for arg in ("-u", key)]
process = subprocess.Popen(
    ["/usr/bin/env", *unset, "/bin/bash"],
    stdin=subprocess.PIPE,
    stdout=subprocess.PIPE,
    stderr=subprocess.STDOUT,
    start_new_session=True,
    text=True,
)
```

**The `keys` and `unset` lines.** The list comprehension produces a `-u <key>` pair for each of the three variables. Bash is then launched through `/usr/bin/env` with those pairs, so the variables are unset and the commands Claude requests do not inherit the API key or either token.

**`stdin` and `stdout`.** Both are pipes. Commands go in through one, and output comes back through the other.

**`stderr=subprocess.STDOUT`.** Errors are interleaved with normal output, which keeps each message next to the output that surrounded it.

**`start_new_session=True`.** The shell gets a process group of its own, so a timeout can kill all of its children.

Two duties remain outside this snippet. The timeout still has to be written, and commands still need checking before they run. For the check, list what is permitted instead of what is forbidden, since a blocklist lets through any command its author failed to foresee. Even an allowlist is just a tripwire for obvious mistakes and not an enforcement boundary. The real control is isolation, which means that this whole session runs inside a container or a virtual machine.